**Several code execution versions in autocomplete: which pairs with AllowedCallers?**

*My slide-generation code uses `CodeExecutionTool20260521Param`. Now I'm adding programmatic tool calling to a different Go request on the Claude API. What do I declare, and what's the caller string?*

For programmatic tool calling, declare `CodeExecutionTool20260120Param` through the union variant `OfCodeExecutionTool20260120`, in the same `Tools` list as your custom tool. The matching string for that tool's `AllowedCallers` is `"code_execution_20260120"`.

```go
Tools: []anthropic.ToolUnionParam{
    {OfCodeExecutionTool20260120: &anthropic.CodeExecutionTool20260120Param{}},
    {OfTool: &anthropic.ToolParam{
        Name:           "lookup_order",
        InputSchema:    anthropic.ToolInputSchemaParam{Properties: map[string]any{"order_id": map[string]any{"type": "string"}}, Required: []string{"order_id"}},
        AllowedCallers: []string{"code_execution_20260120"},
    }},
},
```

The `20260120` suffix appears in the variant, the param type and the caller string alike. No beta namespace or header is involved.